# Computed policy and parent settings in Claude Code

An organization's Claude Code policy usually comes from an admin source such as an MDM policy or a managed settings file. Two mechanisms let a program contribute as well: a policy helper and an embedding host.

## The policy helper

A `policyHelper` is an executable. The MDM policy or managed settings file names it, and Claude Code runs it at startup to compute managed settings. If the source Claude Code selected configures a helper, and the helper emits a `managedSettings` object, that object stands as the session's only managed settings. The replacement extends to keys that Claude Code would otherwise read from every admin source, with a few keys excepted.

## The embedding host

Claude Code is sometimes launched by another application: Claude Desktop, an IDE extension, or an app built on the Agent SDK. Such a host can hand over managed settings of its own through the SDK's `managedSettings` option. Claude Code's name for them is *parent settings*.

When an admin source already supplies the policy, Claude Code can ignore parent settings by default. An administrator who wants both sets `parentSettingsBehavior` to `"merge"` in the highest-priority managed source. One case merges without that key: a Claude Desktop Code tab session where a gateway's `code` settings apply.

Merging carries a risk. Parent settings are filtered, yet some keys that survive the filter can grant access. The host's permission allow rules and sandbox allowlists take effect unless the `allowManaged*Only` locks are set too, and certain keys, `availableModels` among them, fall outside those locks.

## Where the two meet

A `policyHelper` is able to turn parent merging off, so check for a helper when a host's settings fail to merge as expected.